**Claude in Chrome and tab cleanup**

Claude in Chrome opens browser tabs in the course of its work. Claude Code 2.1.221, released August 4, 2026, changed what happens to those tabs: Claude in Chrome closes them once it no longer needs them. The change concerns the tabs that Claude in Chrome itself opened.